**Q: Group DM vs. one-on-one DM with Claude in Slack: any difference for my own connected tools?**

Yes. In a group DM, Claude Tag uses your personal connectors (tools added to your own claude.ai account, like a calendar or email) only after you allow it, and only your own requests use them. The other people in the group DM can't draw on them through their requests. A one-to-one direct message with Claude works differently: your connectors apply on their own. The reason is that a one-to-one DM runs on your own claude.ai account, which is where those connectors live.